**Q: Need the exact model IDs from the Claude 4 generation that accept a JSON schema for the response. Building an allowlist.**

Six Claude 4-generation models support structured outputs, the Claude Platform feature that makes the response follow a JSON schema sent with the request. By family, they are:

- Opus: `claude-opus-4-8`, `claude-opus-4-7`, `claude-opus-4-6` and `claude-opus-4-5-20251101`
- Sonnet: `claude-sonnet-4-6`
- Haiku: `claude-haiku-4-5-20251001`

Copy the strings carefully into your allowlist. Two of them end in a date, `claude-opus-4-5-20251101` and `claude-haiku-4-5-20251001`, while the other four don't. Sonnet and Haiku each have a single Claude 4-generation entry, and Opus has four. Structured outputs are a stable feature, not a beta.